**Q: New to this. My `mcp-tunnel` Helm release is up, with an `echo` route pointing at the sample hello server. How do those tools actually get used from Claude Platform?**

Attach the server to a Managed Agent or to the Messages API. The Anthropic Helm chart installs the tunnel stack on Kubernetes and attaches it to your tunnel. Your upstream MCP servers, the ones the cluster reaches at the addresses under `gateway.config.routes`, are then used by URL in a Managed Agent session or a Messages API request:

```
https://<route>.<your-tunnel-domain>/<path>
```

Here `<route>` is a key from `gateway.config.routes`, and `<path>` is whatever the upstream server serves at. For the sample server, that is `https://echo.<your-tunnel-domain>/mcp`. MCP tunnels on Claude Platform are in research preview, so access has to be requested at https://claude.com/form/mcp-tunnels.